**Routing requests to platform specialists**

To send a user request to the right specialist, a coordinating agent needs a description of each specialist's area and a tool for delegating to it. In Anthropic's example the system prompt lists the scope of CRM, Marketing and Messaging, and `claude-sonnet-5-5` is given three delegation tools. Specialists such as `CRMAgent` and `MarketingAgent` keep their own system prompts and 8-10 tools each. The router is `OrchestratorAgent`, from the January 23, 2026 article "Building multi-agent systems: When and how to use them."

```python
class OrchestratorAgent:
    """Routes requests to specialized agents"""
    def execute(self, user_request: str):
        response = client.messages.create(
            model="claude-sonnet-5-5",
            max_tokens=1024,
            system="""You coordinate platform integrations. Route requests to the appropriate specialist:
- CRM: Contact records, opportunities, accounts, sales pipeline
- Marketing: Campaigns, lead nurturing, email sequences, scoring
- Messaging: Notifications, alerts, team communication""",
            messages=[
                {"role": "user", "content": user_request}
            ],
            tools=[delegate_to_crm, delegate_to_marketing, delegate_to_messaging]
        )
        return response
```